**Q: Quickest way to turn a Claude message object into JSON or a plain dict in Python?**

Use the two helper methods on the response. In the Anthropic Python SDK, responses are Pydantic models, and the message that `client.messages.create(...)` returns has `to_json()` and `to_dict()`. Calling `message.to_json()` gives you a JSON string, and calling `message.to_dict()` gives you a Python dictionary.

```python
from anthropic import Anthropic

client = Anthropic()

message = client.messages.create(
    max_tokens=1024,
    messages=[{"role": "user", "content": "Hello, Claude"}],
    model="claude-opus-5-6",
)

json_str = message.to_json()  # JSON string
data = message.to_dict()      # dictionary
```

Pick `to_json()` when you need serialized text, and `to_dict()` when your code will keep working with the values as keys and items.